**Keeping all Claude Desktop work in one region**

*Quick one: what's the reliable way to stop Claude Desktop on third-party (3P) from sending work to a model in another region?*

Put only that region's model IDs in `inferenceModels`. For an EU-only list, every entry would look like `eu.anthropic.claude-opus-5`. A mixed list leaves openings, because Claude Desktop 20.10192.0 or later switches models automatically. When a model leaves the list, the work can move to an ID with the same region parts as your first entry, or to the default model wherever it runs. Work on a `global.anthropic.` model can move to any listed ID. On Amazon Bedrock, a `global.` ID also lets AWS process requests in any Region, so leave those IDs out too.